Export in Claude Whiteboards (beta) saves a board as a file. Click "Share," go to "Export," and choose PNG. The reverse is not supported: you can't import a board from a file. Adding media is a separate matter, and you can place both pictures and videos on a board while working on it with Claude.